Claude 3 Haiku was compared with Claude Instant 1.2 in a reference answer from the Claude Cookbook's retrieval augmented generation (RAG) guide, published July 2, 2024. The answer described Claude 3 Haiku as faster, more performant and more intelligent than Claude Instant 1.2. It also noted that Claude 3 Haiku had vision capabilities and more up-to-date training data. Both are older models, and the comparison reflects the date of the guide.